MCP connector is the option on Claude Platform for linking Claude to MCP servers, where MCP stands for Model Context Protocol. Building a custom MCP client is a separate path. Developers who choose to write their own client can follow the Model Context Protocol guide to building an MCP client, published at https://modelcontextprotocol.io/docs/develop/build-client.